Volunteers upload field notes to a birdwatching club's app, which turns them into trip reports in overnight batches on Claude Platform on AWS. A curious new contributor asks the developer where the uploads and batches sit, and whether the place where the model runs can be chosen.

Anthropic uses AWS infrastructure to process API requests, run model inference and store workspace content, which includes prompts, outputs, files, Skills and batches. One exception depends on the workspace's age: for workspaces created before September 18, 2026, 00:00 UTC, Anthropic might process requests, store data and run inference outside AWS. The club's workspace dates from August 2026, so the exception covers it. For older and newer workspaces alike, subservices might change without notice.

To pin inference to a specific geography, the developer sets the `inference_geo` parameter. It is set for each request.